**Q: If the Claude apps gateway doesn't recognize a model ID, I figure it can't price it, so that usage doesn't count toward anyone's spend limit. Correct?**

That's mistaken, since an ID the usage meter can't place is never free. The meter first looks for a matching `pricing.overrides` row, then list price for the upstream model ID sent to the provider, then list price for the `models[].id` you mapped to it. If none applies, it charges the unknown-model tier of $5 per million input tokens and $25 per million output tokens.

The gateway tells you when this happens: it warns at boot, and once per ID at runtime, when it uses that tier.